A qualified researcher planning a meta-analysis or secondary analysis may want participant-level data from a finished trial. Under the protocol language of Anthropic's clinical-trial-protocol skill (life-sciences repository), the researcher must state the research question, send the request to the sponsor and enter a data use agreement. The data may become available on reasonable request once the primary manuscript is out, typically 6-12 months later. What is shared is deidentified individual participant data, abbreviated IPD.